**Must I hand-write trial queries before I know if Claude grasped the knowledge base in my prompt?**

Not for a first check. Claude can be asked to produce the questions itself and then answer them from the entries you supplied. Anthropic's IT support example ends its prompt with this request:

```text
Write some test questions for yourself and answer them using the knowledge base, just to make sure you understand how to use the knowledge base properly.
```

The sample response there posed two scenarios, a user locked out of email by a forgotten password and a user working from home who needed internal resources. It answered them from the password reset entry and the VPN entry respectively. Read the self-made questions and answers to see whether Claude picks the right entries and follows their steps.